A freelance copywriter has to deliver ad ideas for a language-tutoring client by Friday. Her drafts all sound alike, one makes a promise she cannot back up, and the client wants something that can be tested once the ads run.

Automations.app's plugin in the Claude marketplace, PPC & Paid Media Skills - Automations.app, includes a skill for this stage of the work. It is called `ppc-ad-creative-brief`, and it drafts a differentiated ad creative matrix for paid search or social. The matrix comes with verifiable claims and a testable message. Each part matches one of her problems: differentiation keeps the ideas from repeating one another, verifiable claims replace the promise she cannot support, and a testable message gives the client something to measure. She would add the plugin to Claude and use this skill to draft the brief.